The finance lead at a translation bureau asks how large the bill could get if an agent decides by itself to split a catalog job among many helpers. The bureau is about to run self-hosted Claude Managed Agents 0.20.0.

The relevant feature is dynamic workflows, which are on by default in 0.20.0. In that release, one workflow run became able to start up to 1,000 agents. An agent whose `multiagent` type is `multiagent_20261001` can also start a run without being asked, so the spending may begin with no human request for it.

The bureau should list its agents with that type. If workflows stay on, it needs to limit what a run spends. It can also set `workflows.enabled` to `false`, which avoids the first run, after which rollback requires restoring a backup.